**Confirming that a change matches the plan**

Suppose you wrote down requirements and edge cases before Claude Code built a feature, and now you want to know whether every one was covered. A general bug hunt answers a different question. To get a review measured against the plan, write the review prompt yourself and point it at the plan file:

```text
use a subagent to review the rate limiter diff against SPEC.md, check every requirement is implemented and the listed edge cases have tests, report gaps that affect correctness and skip style
```

This prompt asks for implemented requirements, tested edge cases and correctness gaps only, and it leaves style comments out.